An invoice extracted with Claude's structured outputs (a reply conforming to a JSON schema) might need at least one line item, each an object of a known shape. The Claude PHP SDK can send both requirements in the schema, where the API enforces them:

```php
class LineItem implements StructuredOutputModel { use StructuredOutputModelTrait; public string $label; }

class Invoice implements StructuredOutputModel
{
    use StructuredOutputModelTrait;

    #[Constrained(itemClass: LineItem::class, minItems: 1)]
    public array $items;
}
```

The element shape comes from the `itemClass` argument of `#[Constrained]`, and the at-least-one rule from `minItems: 1`. Arrays of scalars such as `string[]` get no `items` schema.